Hana, a web designer who built an agent for client reports, notices its summary page shows old results. She wonders whether updating it means regenerating the whole file.

It does not. The `wrap-up` skill in anthropics/launch-your-agent tells Claude that `agent-overview.html` already exists from the Claude Managed Agent build, so it should edit only the slots that changed. Those are the status pill, top-bar IDs and stat cells, run-log `<tbody>` rows, eval verdicts, the schedule with next run times, Console links for the key's workspace, and the v1/v2 next directions. Styling stays in the sibling `overview.css`, which is linked and never inlined.

There is one exception. If `agent-overview.html` or `my-agent/overview.css` is missing, Claude first uses `cp` to copy the CSS from the launch-your-agent skill's `references/` folder, then writes the HTML once.